**ankra-app-integrations**

The `ankra-app-integrations` skill in the Ankra plugin for Claude connects an application to services and secrets that already exist in an Ankra organisation. Its examples include an LLM gateway such as LiteLLM or vLLM, a container registry such as Harbor, a database and an object store. The condition in its description is that these services and secrets are already present in the organisation.